**What comes back after archiving a service account**

An HTTP 200 response whose body is a `ServiceAccount` object signals that the Claude API has successfully archived a service account, a named non-human identity in the caller's organization. The request that produces it may include an `anthropic-version` string header, though that header can be omitted because it is optional. Both details describe the Archive Service Account endpoint, which is a POST to `/v1/organizations/service_accounts/{service_account_id}/archive`.